**Q: I've edited research notes for years, and I gather the earnings-reviewer plugin wants figures up front instead of adjectives like "strong". Is that its house style?**

It is. The writing style rules in the plugin's earnings-analysis skill, from Anthropic's financial-services repository, tell the writer of an earnings update report to lead with numbers. Their example is "Revenue grew 15% to $1.2B" rather than "Strong revenue growth".

Three more rules accompany that one. The report writes "vs." instead of "versus", it stays direct and concise, and it focuses on what is new. The template puts that last word in capitals: "Focus on what's NEW".